A required integer left at `0`, or a required string left empty, still goes out on the wire when you call the Claude API through the Anthropic Go SDK. The same holds for a required `time.Time` at its zero value. The reason is the struct tag: these fields carry `api:"required"` and lack `omitzero`. For request fields, the library adopts the `omitzero` behavior introduced in `encoding/json` with Go 1.24, so a required primitive without that option is serialized whether or not your code assigned it.